# `"drop_block"`: good uses, bad use, exit condition

`prefix_mismatch_behavior: "drop_block"` (inside `thinking.block_binding`, beta header `thinking-binding-controls-2026-08-01`) has the Claude API drop invalid thinking blocks instead of returning the "bound to a different conversation" error. It fits existing conversations that hold a change you're in the middle of fixing, and planned drops, for instance after a summary you wrote yourself. It should not stay on to mask a change your code continues to make. Once the invalid blocks have left the history, you can stop sending it.